A plumbing company's office manager, Tomás, suspects that part of the monthly ad spend goes to searches from people who will never book a repair. He wants to find those searches and block them, and he also wants to confirm that bookings are being counted.

The marketplace listing for "OG for Google Ads: Manage, Audit & Report", a plugin in the Claude marketplace, names each of these jobs. According to the listing, the plugin can audit a Google Ads account, show which search terms waste budget, add negative keywords (terms that the ads should not appear for) and check conversion tracking.

Tomás could go in that order: audit first, review the wasteful search terms, add negatives, then check tracking. The listing also says the plugin can create campaigns and ads, change budgets and bids, and research keywords, all requested in plain words.